"Single use link" and "Create shares" are two Zoom Scheduler API endpoints that use write scopes. The Zoom plugin's granular OAuth scopes reference files the first under scheduling links and the second under shares, giving each an unsuffixed scope and an `:admin` variant:

```
Single use link  scheduler:write:single_use_link, scheduler:write:single_use_link:admin
Create shares    scheduler:write:share, scheduler:write:share:admin
```